The Claude bash tool has no model restriction: every model supports it through the Messages API, at `/v1/messages` with the `bash` tool included. The platforms that carry it are the Claude API, Amazon Bedrock, Amazon Bedrock (bedrock-runtime), Claude Platform on AWS, Claude Models on Google Cloud (Anthropic managed), Claude Models on Google Cloud (Google managed) and Microsoft Foundry.